**Which kind of user profile do I create by hand for EFS?**

*Our infrastructure is scripted, so EFS went on via the Admin API rather than through Console clicks. We want one profile for the whole app and none is approved. What do I create?*

Create an `application` user profile, then request Enterprise Frontier Safeguards (EFS) approval for it. That's the route on Claude Platform in two cases when no approved profile exists: you turned on EFS with the Admin API, or the Claude Console didn't ask about your end users. Request the approval from your Anthropic account team, or from the Anthropic sales team if you have no account team. One profile covers the application only if your answer about end users is No and you hold the key and bucket.